**Self-test: MCP tunnel images behind an intercepting proxy (Claude Enterprise)**

Each item concerns an MCP tunnel whose HTTP forward proxy intercepts TLS. An image whose connections the proxy inspects must trust the proxy's certificate authority (CA).

1. Which image runs the setup component?
2. An install uses a setup token and exempts the tunnel client. What gets rebuilt, and what changes if all connections are inspected?
3. `docker pull` of a published image succeeded. Was Anthropic's signature checked?
4. What belongs in the build directory?
5. You rebuilt `tunnel-gateway`. Where do you pin it?

**Answers**

1. It runs from `tunnel-gateway`, as does `mcp-proxy`, the stack's own proxy. `tunnel-client` is the only other image.
2. `tunnel-gateway` is rebuilt under the exemption, and both images are rebuilt under full inspection. A running install keeps to this rule after token revocation if the setup component created its CA, since a later setup run can fail without the proxy's CA.
3. No. Docker, Helm and Argo CD don't check the signatures on the chart and images. Use cosign 3 or later ahead of every install or upgrade. Your own builds have no Anthropic signature to check.
4. The directory starts empty and receives `forward-proxy-ca.crt` (PEM, without a private key or any other CA) and this Dockerfile:

```dockerfile
# check=skip=InvalidDefaultArgInFrom
ARG IMAGE
FROM ${IMAGE}
COPY --chmod=644 forward-proxy-ca.crt /etc/ssl/certs/forward-proxy-ca.crt
```

5. On Docker Compose, set `PROXY_IMAGE` in `.env` as `<repository>@<digest>`. On Helm, set `repository` and `digest` under `gateway.image` in `values.yaml`, reusing the existing `gateway` key. The equivalents for `tunnel-client` are `TUNNEL_CLIENT_IMAGE` and `tunnel.client.image`.